A `refusal` left on the last response is an outcome that every self-written Claude retry loop has to plan for. It appears when each model on the list has declined the request, for instance `claude-haiku-5-5` and then `claude-sonnet-5-5`. With no more models to call, the loop finishes and `stop_reason` still reads `refusal`. The application then displays a message of its own to the user.